**App Credentials in the Zoom Marketplace**

App Credentials is the part of an app's page in the Zoom Marketplace (marketplace.zoom.us) that shows its Client ID and Client Secret. In the Zoom plugin's Hello World Zoom App quick start, copying those two values into the project's `.env` file is the first item of Marketplace configuration. They replace the placeholders in these two lines:

```ini
ZOOM_APP_CLIENT_ID=your_client_id
ZOOM_APP_CLIENT_SECRET=your_client_secret
```